**What `Aws\Client` and `GoogleCloud\Client` have in common**

`Anthropic\Aws\Client` (Claude Platform on AWS) and `Anthropic\GoogleCloud\Client` (Claude Models on Google Cloud, Anthropic managed) share two traits in the Anthropic PHP SDK. Both are in beta, and both depend on one additional package as a soft dependency. The AWS client requires `aws/aws-sdk-php`, and the Google Cloud client requires `google/auth`.

```bash
composer require "aws/aws-sdk-php"   # for Anthropic\Aws\Client
composer require "google/auth"       # for Anthropic\GoogleCloud\Client
```